**Q: Can I load just a dollar or two onto my Claude API account to run a quick prompt test? Also, which screen sells credits?**

A dollar or two is below the floor. Every purchase of Claude API credits has to be $5 USD or more. Credits are sold in the Claude Console, on its Billing page, which lives at `platform.claude.com/spending/billing`. Standard accounts can pay there with a major credit card. Since the Claude API has no free tier and new accounts start without free credits, that $5 USD purchase is the smallest way to buy in. Holders of a Claude Max, Ultra, or Team plan can claim their plan's monthly API credits instead of buying.